# Which Get Skill Request Fits Your Platform?

Retrieving a skill by ID (the Get Skill operation, `GET /v1/skills/{skill_id}`) is available through four routes: the Claude API, Claude Platform on AWS, Google Cloud (Anthropic managed) and Microsoft Foundry. Every example URL ends in `/v1/skills/$SKILL_ID` and sends `anthropic-version: 2026-10-21`. The host and the credential are what change.

| Where you call Claude | Credential in the example |
|---|---|
| Claude API (`api.anthropic.com`) | Bearer API key |
| Claude Platform on AWS | AWS SigV4 signing |
| Google Cloud, Anthropic managed | Bearer gcloud application-default access token |
| Microsoft Foundry | `api-key` header |

**If you call Anthropic directly,** send your API key as a Bearer token:

```bash
curl https://api.anthropic.com/v1/skills/$SKILL_ID \
    -H 'anthropic-version: 2026-10-21' \
    -H "Authorization: Bearer $ANTHROPIC_API_KEY"
```

**If you use Google Cloud with the Anthropic-managed offering,** the header is also `Authorization: Bearer`, but the token comes from gcloud, and the URL names your project and workspace:

```bash
curl https://claude.googleapis.com/v1/projects/$ANTHROPIC_GOOGLE_CLOUD_PROJECT/locations/global/workspaces/$ANTHROPIC_GOOGLE_CLOUD_WORKSPACE_ID/invoke/v1/skills/$SKILL_ID \
    -H 'anthropic-version: 2026-10-21' \
    -H "Authorization: Bearer $(gcloud auth application-default print-access-token)"
```

**If you use Microsoft Foundry,** your resource name forms the host, and the key goes in `api-key`:

```bash
curl https://$ANTHROPIC_FOUNDRY_RESOURCE.services.ai.azure.com/anthropic/v1/skills/$SKILL_ID \
    -H 'anthropic-version: 2026-10-21' \
    -H "api-key: $ANTHROPIC_FOUNDRY_API_KEY"
```

**If you use Claude Platform on AWS,** the request is signed with SigV4 using AWS credentials, through curl's `--aws-sigv4` option, and is sent to `aws-external-anthropic.$AWS_REGION.api.aws`.